# Worked example: reading a plugin marketplace validation report

A Claude Enterprise organization calls the Plugins API endpoint Validate Plugin Marketplace Repository to learn whether its public GitHub marketplace would synchronize into claude.ai. This sample 200 response uses placeholder text to show the shape:

```json
{
  "commit_sha": "9fceb02d0ae598e95dc970b74767f19372d61af8",
  "manifest_error": "manifest_error",
  "manifest_error_code": "marketplace_sync_manifest_not_found",
  "plugin_errors": [
    {
      "error": "error",
      "error_code": "marketplace_sync_plugin_missing_manifest",
      "name": "name"
    }
  ],
  "plugin_warnings": [
    {
      "name": "name",
      "warnings": [
        {
          "error_code": "marketplace_sync_zipball_symlink_dangling",
          "message": "message"
        }
      ]
    }
  ],
  "ref": "main",
  "total_plugin_count": 0,
  "type": "plugin_marketplace_validation_report",
  "valid": false
}
```

The report is meant to tell you whether `marketplace.json` is well-formed, which plugins a synchronization would skip and why, and which plugins have warnings. In the sample, `manifest_error` sits beside `manifest_error_code`, each `plugin_errors` entry holds `name`, `error` and `error_code`, and each `plugin_warnings` entry holds a `name` and a `warnings` list of `message` and `error_code` pairs.

Pay attention to `ref` if the request left it out. The request's `ref` can name a branch, whose tip is validated, or give a commit's full 40-character SHA. With no value, the endpoint uses whichever branch a synchronization would read. That is usually the default branch, and when it is another branch, the report's `ref` identifies it.

Interpret findings about external plugin sources with the fetch rules in mind. Sources outside the marketplace are requested from GitHub anonymously, so a private one appears as not found or as requiring a GitHub sign-in. Sources hosted somewhere other than GitHub are left unfetched, with a note that the check happens when the marketplace really synchronizes.